**Q: We manage environments on Claude Platform on AWS from a deploy script. Which IAM permissions cover creating, listing, changing and removing them?**

Claude Platform on AWS controls access through AWS IAM, and each API route maps to an action under the `aws-external-anthropic` prefix. These five cover the operations you listed:

| Action | Route |
| --- | --- |
| `CreateEnvironment` | `POST /v1/environments` |
| `ListEnvironments` | `GET /v1/environments` |
| `UpdateEnvironment` | `POST /v1/environments/{id}` |
| `ArchiveEnvironment` | `POST /v1/environments/{id}/archive` |
| `DeleteEnvironment` | `DELETE /v1/environments/{id}` |

"Removing" can mean two things here. Archiving and deleting are separate actions, so grant whichever one your script calls. In a policy, write each name with its prefix, for example `aws-external-anthropic:UpdateEnvironment`. A `POST` to the collection needs the create action, while a `POST` to a specific environment ID needs the update action.